Your own systems are where a customer's eligibility gets checked, yet the verdict isn't yours. After the check, you mark the customer's user profile as eligible, and the decision to approve or decline passes to Anthropic. The user profile is the API record that separates that customer's Claude requests from others. Paths with no eligibility requirement skip this flow, and so do platforms whose customers, by Anthropic's instruction, apply directly. Otherwise, this is how customers are approved for Enterprise Frontier Safeguards (EFS), in beta for customer traffic.